`interleaved-thinking-2025-05-14` is the Claude API beta that lets Claude think after tool results when a request uses extended thinking, the fixed budget set by `budget_tokens`. If the beta is absent, thinking happens a single time, at the start of the turn. Interleaving works only on certain models: Claude Opus 4.6, for example, ignores the beta and needs adaptive thinking for this purpose.